A developer who moves from Anthropic's hosted Claude Managed Agents service to a self-hosted server finds the same API, so the SDK and the `ant` CLI still work. The credential for requests changes, however. Where the hosted service takes a Claude API key, a server that you operate yourself takes a key that setup generates. In self-hosted Claude Managed Agents, this counterpart is named the server API key.